**Two format rules for answering programmatic tool calls**

Programmatic tool calling (Claude API, code execution tool `code_execution_20260120` or later) pauses Claude's code until the application supplies results, and the reply has a strict shape. First, the `user` message holds `tool_result` blocks only, with no `text` block beside them, not even at the end. Second, each result's `content` is a string or `text` blocks, since image, document and other block types are rejected. A valid JSON reply:

```json
{
  "role": "user",
  "content": [
    {
      "type": "tool_result",
      "tool_use_id": "toolu_01",
      "content": "[{\"customer_id\": \"C1\", \"revenue\": 45000}]"
    }
  ]
}
```